List Plugin Marketplaces, in the Claude API's Plugins API, can be called from curl with a URL and two headers:

```bash
curl https://api.anthropic.com/v1/organizations/plugin_marketplaces \
    -H 'anthropic-version: 2026-10-21' \
    -H "Authorization: Bearer $ANTHROPIC_API_KEY"
```

The first header sets the API version and the second carries the key. The command lists the organization's plugin marketplaces and its members' personal ones, newest first. It works for Claude Enterprise organizations only, and not for Claude Platform (Claude Console) organizations or organizations with HIPAA readiness enabled.